**Saga — Project Tracker for AI Agents: Purpose and Structure**

Saga — Project Tracker for AI Agents is a plugin listed in the Claude marketplace. Its listing calls it "a Jira-like project tracker MCP server for AI agents". An MCP server is a program that offers tools for an AI assistant to call, so the intended user of this tracker is the agent doing the work. The listing names four traits: the tracker is backed by SQLite, it is scoped per project, it has a full hierarchy, and it logs activity. The stated aim is that "LLMs never lose track."

The problem Saga addresses is continuity across sessions. Project information can end up spread over scattered markdown files, and Saga is offered as the replacement for them. It gives the assistant a structured SQLite database that holds six kinds of record: projects, epics, tasks, subtasks, notes and decisions. The assistant tracks these from one session to the next.

Four of those record types form the hierarchy, which the listing writes as Projects > Epics > Tasks > Subtasks. A project sits at the top. Epics come directly beneath it, tasks come beneath epics, and subtasks are the lowest level.

Storage follows the per-project scoping. Each project has its own self-contained SQLite file, named `.tracker.db`, so two projects tracked with Saga have two such files. According to the listing, this arrangement needs zero setup.